A long-term substitute, handed an English class on short notice, writes only "I need a reading lesson for tomorrow." He has little time for a questionnaire.

The `k12-lesson-plan-creation` skill in Claude for Teachers limits what Claude asks about English language arts (ELA) lessons. When key information is missing, Claude is told to ask in this priority order:

1. grade level, if missing
2. topic or text, if missing
3. lesson type for K–2, if the standard doesn't clarify it
4. state, if not inferrable

Everything else is to be inferred. Three defaults apply silently: a length of 45–60 minutes (45 minutes allowed for K–2), universal access design, and CCSS as the standards framework, which a detected state's framework overrides. Since the substitute gave neither grade nor text, those come first, and lesson length is not on the list of questions.